**Decision guide: does the CoinMarketCap plugin cover the data you need?**

CoinMarketCap MCP is the name that the Claude marketplace listing uses for the CoinMarketCap plugin's cryptocurrency analysis tools. The cases below match a need with a capability that the listing states.

**You need a current price.** CoinMarketCap MCP offers real-time price quotes. The tool list includes `get_crypto_quotes_latest`.

**You need a view of the market as a whole.** Global market metrics are available, including the Fear and Greed Index, and so is BTC/ETH dominance data. One listed tool is named `get_global_metrics_latest`.

**You need on-chain figures.** The plugin's on-chain metrics include address distribution, whale tracking and transaction fees.

**You need derivatives figures.** Open interest, funding rates and liquidation volumes are the examples of derivatives data that the listing gives. The tool with "derivatives" in its name is `get_global_crypto_derivatives_metrics`.

**You need context rather than numbers.** CoinMarketCap MCP keeps a user informed with the latest crypto news, trending narratives and upcoming macro events.

**You need to search or look something up.** Two tools carry the `search_` prefix, `search_cryptos` and `search_crypto_info`. The list also holds `get_crypto_info` and `get_crypto_metrics`.

For example, a person who wants to check a real-time quote, see the Fear and Greed Index, review funding rates and read the latest crypto news would find all four items among the capabilities that CoinMarketCap MCP states.